**Q: A message with two pictures failed to send in the Claude tab. How long does Claude Desktop on third-party (3P) keep it? I remember about a week.**

A week matches versions before 20.10192.0. The app keeps the message and its pictures until you send or discard the message, for about a week at most. In Claude Desktop 20.10192.0 or later, it can keep them for up to 37 days, in some cases even after the task is deleted.

The text and file paths can be in `Local Storage/` in the application-data directory. In Claude Desktop 20.3155.0 or later, the pictures can be in `IndexedDB/`. The same applies to a message that Claude hadn't read when the app quit.